**I've been writing `.slint` files for a while, and my current headache is hooking the UI up to my Rust code. Is the `slint` piece of Slint AI Plugins meant for that, or only for the UI code itself?**

It is meant for both. The `slint` component of Slint AI Plugins, a plugin in the Claude marketplace, is described in its listing as something to use when writing, editing, debugging, or reviewing `.slint` UI code, or when wiring that code to another language. Four languages are named for the wiring: Rust, C++, JS and Python.

Connecting a `.slint` interface to Rust therefore falls directly within the component's stated use. The same holds for a developer reviewing a colleague's `.slint` file, tracking down a bug in one, or linking one to a C++, JS or Python program.